Allowed hosts on a connected gateway, cloud role, or authorization server can be changed after setup in Claude Tag's federated agent access. Starting from the connector on the **Claude's connectors** tab, the admin finds the connection in the **Access from** table and clicks its **⋮** menu. Selecting **Edit** in that menu brings up the dialog titled **Edit connection**.